An escape-room business used an agent to design a pirate-themed room. The design is done, and the developer wants nobody to add more instructions to that conversation, while the staff can still look back at how each clue was chosen. Claude Managed Agents (beta) offers two ways to close a session, and archiving is the one that fits: it keeps the history and blocks new events.

Deleting goes much further. It is permanent, and it removes the session record, its events, and its sandbox. It makes sense only when the history is no longer needed, for example after the room has been torn down. Neither operation works on a running session. If the agent is still busy, send the `user.interrupt` event and wait for the session to go `idle` before archiving or deleting.